Every three months, Lucía starts her survey analysis by digging up the previous summaries and retyping her team's rules for keeping respondents unnamed. She keeps those rules in a note and pastes them in each time.

For teams that run engagement surveys each quarter, Claude Cowork offers a better arrangement: create a project from the parent engagement folder. A single quarter's working folder, such as `People / engagement-Q2`, holds that cycle's survey export, org roster and previous brief. The parent folder is the one above the quarterly folders.

Lucía creates the project from that parent folder rather than from one quarter's folder, so prior cycles and her anonymization rules stay attached. For each new quarter she gathers that cycle's files in a working folder, and Claude writes the People brief and action plan back to it.